`$.command.list` is the call through which the next-steps plugin gets the skills and slash commands of the current session: plugin, user and MCP ones, along with their descriptions. The plugin includes them in the question it sends to the fork, the copy of the session it asks for likely next prompts. As a result, a suggestion can take the form `/skill arguments`, as in `/code-review high`. Any suggestion naming a command that the session does not have is dropped.